**How should my MCP client deal with a Claude reply that gets truncated?**

Check for a `stop_reason` of `max_tokens`, which means the reply was cut off at the request's token limit. The Python "Build an MCP client" tutorial shows the partial text, labels it as incomplete, and ends its request loop without adding that reply to the conversation history:

```python
final_text.extend(content.text for content in response.content if content.type == "text")

if response.stop_reason == "max_tokens":
    final_text.append("[Reply cut off at the max_tokens limit]")
    break
```

`response` comes from `messages.create`, and `final_text` collects what the user sees. The tutorial's model, `claude-haiku-5-5`, thinks adaptively unless told otherwise, and `max_tokens` caps thinking plus the reply. The tutorial sets it to 10000 to leave room for both.